Importing the executor gives a Python project built on anthropics/commerce-agents two things that every added flow must respect: gates for the role's write tools and enrichment for its presentation tools. A separate requirement concerns the tool registry, where each tool holds its slot permanently no matter what the request is, following the commerce-prompt-caching skill. These requirements are the wiring rules stated by the `/add-commerce-flow` command in the commerce-builder plugin for Claude Code.